No single agent configuration won on every latency measure when 32 of them were run against the same 154 tasks, three rounds each. Most were accurate enough: 25 settings reached the required 95%. The count of 32 came from four loop variants (prefetch on or off, bigger lookup pages on or off) multiplied by eight combinations of model and effort drawn from Haiku 5.5, Sonnet 5.5 and Opus 5.5 with fast mode. These results appeared in the Claude Cookbook titled "Latency Optimization on the Claude API" on November 2, 2026, which warns that latency shifts with service conditions and may not replicate.